**I heard Claude connector file transfers are capped at about 1 MB. Does that rule out sending a 20 MB CSV?**

No. The cap applies to your MCP server's response, and the file travels separately. Under the experimental MCP files extension (`io.modelcontextprotocol/files`), three kinds of response must stay under 1,000,000 bytes, with room to spare: one that finishes an upload, one that asks Claude to send a file, and one that returns a file. Claude can refuse a response that exceeds the limit.

The bytes at a target, the URL that a file is uploaded to or downloaded from, don't count toward it. A small result that points to a 20 MB CSV fits, although the download has its own time limits.